**How do I look up one specific certificate on an MCP tunnel through the Admin API?**

I have a tunnel with a certificate registered on it, and I know both IDs. Is there a call that gives me just that certificate's record?

**Answer:** Yes. The Claude Admin API has a Get Tunnel Certificate endpoint, which retrieves a single certificate registered on an MCP tunnel when you give it the certificate's ID. Be aware that this endpoint is deprecated: it will be removed once a migration window ends. Integrations already built on it keep running during that window with the `mcp-tunnels-2026-05-19` beta header and the `org:manage_tunnels` scope. If you are writing something new, use `/v1/tunnels` on the Claude API, which supersedes it.